A blocking question goes to the advisor when two sources give conflicting data for one fund at an identical as-of date. The tolerance is tight: commitment and called-to-date must match exactly, net asset value may differ only by rounding, and undated facts, like a lockup's end or a capital call's due date, must also match. Labeling both values is not enough, and Claude may not choose one or defer the matter to the brief's "For the advisor" section. Any version produced before the reply is marked a draft with the conflict still open. Anthropic's Claude for Financial Advisors plugin specifies this in its alts-brief skill.